**`ReadMcpResourceTool` output (Python Agent SDK)**

`ReadMcpResourceTool`, which reads an MCP resource, returns a dict containing a `contents` list. Each item has `uri`, an optional `mimeType`, `text`, and `blobSavedTo`. The `text` key holds text content, or a note about the binary content. `blobSavedTo` is the saved file's path and appears when Claude Code saved binary content to disk. A top-level `error` appears when the server couldn't read the resource.

```python
{
    "contents": [
        {
            "uri": str,
            "mimeType": str | None,
            "text": str | None,
            "blobSavedTo": str | None,
        }
    ],
    "error": str | None,
}
```